Greta runs Claude Code's self-hosted runners for her company. Her hook script starts a runner whenever a request arrives, and she would like it to record whether the request followed a lost runner or a resumed session.

Claude Code 2.1.318 added `CLAUDE_RUNNER_SPAWN_REASON` to the orchestrator's spawn-runner hook environment. The variable says why Anthropic sent the request, with values such as `runner_lost` or `resumed`. It is unset when no reason was sent, so her script has to handle its absence:

```bash
echo "reason: ${CLAUDE_RUNNER_SPAWN_REASON:-none sent}"
```

The two values are examples, so Greta logs whatever arrives and doesn't assume that they are the only ones.